# Incident review: one approval ended three paused scripts

**Product:** Claude Managed Agents (beta, header `managed-agents-2026-04-01`), in a session with async tools and a session budget.

**What happened.** An agent was analyzing build logs with three scripts on one thread. The scripts produced output faster than the agent read it, so the server paused them for unread output. While they were paused, the session reached its budget cap. One call on that thread remained open, waiting for an engineer's approval, and no other call on the thread was running. The engineer approved it and planned to raise the budget afterward.

The approved call ran, because a call that the developer allows at the cap still runs. When it finished, the thread had no call running and none waiting on the developer. That is the condition under which the server ends scripts that it paused for unread output, and all three ended.

**What behaved as designed.**

- A script on a second thread kept going after the cap. Open scripts and their open calls can continue, and they add to the list cost until they end.
- That script then tried a new call. New calls don't run at the cap, so it received an error.
- It retried with another call. After a second attempt like this, the server ends the script once its open calls have results.

**Corrective action.** The order of the two steps was wrong. To preserve paused scripts, raise or remove the budget before any open call on that thread gets a result. When the open call is waiting on a person, change the budget first and answer the call second. The runbook now lists the steps in that order.